A developer maintains a sales-research agent that relies on server tools and on CRM tools reached through the MCP connector. He instrumented the Anthropic SDK, and his dashboard now shows one long request, with nothing to explain what happened during those forty seconds.

The missing detail comes from OpenTelemetry API tracing. Four things are captured by API tracing and not by SDK tracing:

- each model run within a request
- Managed Agents turns
- server tools run by the Claude API
- MCP connector tools run by the Claude API

To see them, someone with Admin permission adds a destination in the Claude Console or with the Admin API. This is supported on the Claude API, Claude Platform on AWS, and Claude Models on Google Cloud (Anthropic managed). If he keeps his SDK tracing in place, the SDK and API spans, meaning the recorded steps, show up together in one trace.